**Creating Zoom test accounts from code**

Developers with a Zoom admin account can generate test users through the API. The Zoom plugin for Claude shows how in its testing guide, under "Programmatic Test Users". The request authenticates with a bearer access token and sends this body, in which a `type` of 1 marks a Basic user:

```javascript
{
  action: 'create',
  user_info: {
    email: 'testuser+1@yourcompany.com',
    type: 1,
    first_name: 'Test',
    last_name: 'User'
  }
}
```

The header is `Authorization: Bearer` followed by the token, and the call is a POST to the users endpoint, `https://api.zoom.us/v2/users`.